Kenji is designing a database table for a language-practice app. He wants columns for whatever Anthropic sends back after the app registers a learner, and he would rather not guess the shape.

The call is Create User Profile on the Claude API, `POST /v1/user_profiles`, which registers a platform's end customer. A successful response has status 200 and is an object marked `"type": "user_profile"`. Its other fields are:

- `id`, the value to send on requests made for that customer
- `access_type`
- `created_at` and `updated_at`
- `enforcement_actions` and `enforcement_status`
- `external_user_details`, `metadata` and `name`
- `programs`, the profile's standing in each Anthropic program

Two fields depend on headers. `programs` is present when the request sends no user-profiles beta header; `user-profiles-2026-09-04` and earlier beta headers serve `trust_grants` instead. `external_user_details` is absent under the legacy `user-profiles-2026-03-24` and `user-profiles-2026-08-18` beta headers.